**How to answer tool calls in a Claude Managed Agents session**

These steps follow the assistant-ui quickstart (`managed-agents/assistant-ui` in anthropics/claude-quickstarts), a chat-based spreadsheet analyst in which the user approves each shell command before it runs.

1. **Detect the pause.** A tool such as bash that needs approval stops the session. It emits `session.status_idle` with the following value and waits for an answer:

   ```
   stop_reason: { type: "requires_action", event_ids: [...] }
   ```

   The quickstart's reducer, the function that converts events into chat messages, uses this event to put `approval: { id }` on the tool part. Since the pending request sits in the event log, the Allow/Deny gate is still there after a page reload.

2. **Use the event id.** The decision is sent as a `user.tool_confirmation` event. Its `tool_use_id` must be the `sevt_...` id of the `agent.tool_use` event, read from `stop_reason.event_ids`.

3. **Send one batch.** If several tools are blocking at the same time, put all their confirmations in a single `events.send`. A second send that races the first can be rejected with `400 no non-archived thread is waiting on tool_use_id`. The quickstart's controller debounces clicks into a batch to avoid this.

4. **Recover from that 400.** Refetch the latest `requires_action` and answer only the ids that it still lists.

5. **Handle custom tools separately.** A custom tool takes a result, sent as `user.custom_tool_result` and keyed by `custom_tool_use_id`. Sending `user.tool_confirmation` for a custom tool id returns a 400. The quickstart's custom tool is `show_chart`, which the controller answers automatically the moment it renders. If the tab closes mid-turn, the answer goes out the next time the session is opened.